**How to run one Messages API request in the US and confirm it (Python SDK)**

The Claude API lets a single request choose the geography where model inference runs. This guide does so with the Anthropic Python SDK and Claude Opus 5.6.

1. Pick a model that supports the option. The `inference_geo` parameter works on Claude 4.6 and later models, which includes `claude-opus-5-6`.
2. Choose a value. With `"us"`, inference stays on US-based infrastructure. With `"global"`, the default, it may run in any available geography.
3. Pass `inference_geo` directly to `client.messages.create`, at the same level as `model` and `max_tokens`.
4. Read the result from the response's `usage` object.

```python
client = anthropic.Anthropic()

response = client.messages.create(
    model="claude-opus-5-6",
    max_tokens=1024,
    inference_geo="us",
    messages=[
        {"role": "user", "content": "Summarize the key points of this document."}
    ],
)

for block in response.content:
    if block.type == "text":
        print(block.text)
# Check where inference actually ran
print(f"Inference geo: {response.usage.inference_geo}")
```

The final line reports where the work was actually done. In the raw JSON, that field appears beside the token counts:

```json
{
  "usage": {
    "input_tokens": 25,
    "output_tokens": 150,
    "inference_geo": "us"
  }
}
```

The parameter can be used on three platforms: the first-party Claude API, Claude Platform on AWS, and Claude Models on Google Cloud (Anthropic managed). The OpenAI SDK compatibility endpoint does not offer it, so code that needs to set `inference_geo` calls the Messages API itself, as shown above.